**How busy is the support inbox, and how fast do we reply?**

Each month a support lead counts messages by hand to estimate peak hours and reply times. For a developer automating that, the Email Analytics Dashboard example for the TypeScript email agent demo in `anthropics/claude-agent-sdk-demos` lays out the data. The example comes from the demo's UI State and Components Specification, a design spec that does not describe shipped behavior.

The metrics sit in persistent UI state with the ID `email_analytics` and seven fields:

```typescript
initialState: {
  volumeByDay: {},
  volumeByHour: {},
  volumeBySender: {},
  responseTimeByContact: {},
  avgResponseTime: 0,
  unreadCount: 0,
  totalEmails: 0
}
```

A listener script named `analytics-tracker-listener.ts` updates this state on every email event, which replaces the manual counting. Two actions serve the monthly review: `filter-analytics.ts` filters by date range, and `export-analytics.ts` exports a report. Components display volume trends, response time analysis and top senders.